**Categories come second, after the examples**

A developer who wants clear moderation categories for a Claude-based moderator should not begin by listing them. The work starts with concrete comments or posts: some that the application must catch, some that it must allow, and tricky borderline ones that could trip up a moderation system. Reading back through that collection then yields a well-defined category list. Creating this example content is the first step in building content moderation with Claude.